**Q: Our Claude Code OpenTelemetry dashboard shows two session IDs on cloud runs, and one of them changes partway through. Which is which?**

The one that changes is `session.id`. It is Claude Code's own session ID, and running `/clear` replaces it. The other, `ccr.session.id`, is the cloud session identifier. It appears on sessions that run in a cloud environment and holds the value of `CLAUDE_CODE_REMOTE_SESSION_ID`. To tell cloud sessions apart, group or filter on `ccr.session.id` rather than `session.id`.

Both are standard attributes, shared by Claude Code's metrics and events. A single variable, `OTEL_METRICS_INCLUDE_SESSION_ID`, controls the two of them, and it defaults to true, so you get them without extra configuration.